Mateo builds an agent that drives a legacy desktop inventory program through the Claude Messages API (`POST /v1/messages`). He wants to change one of the agent's actions, zooming, and leave clicking, scrolling and screenshots as they are.

The computer toolset handles this in a single `tools[]` entry with `type: "computer_toolset_20260801"` and no `name`. Its optional `configs` object holds overrides keyed by member name, where a member is one action of the computer tool family. The keys include `middle_click`, `mouse_move`, `right_click`, `screenshot`, `scroll`, `triple_click`, `wait` and `zoom`. Each key is optional or null, and a member's defaults apply wherever its key is absent. Every member is enabled by default, so Mateo writes only the `zoom` key:

```json
{
  "type": "computer_toolset_20260801",
  "configs": {"zoom": {"enabled": false}}
}
```

The single-tool option `enable_zoom` is not a field of a toolset entry.